Consider three jobs that call the Claude API without a static key: a backend registered as an Okta service application, a batch process on Google Cloud, and a build workflow on GitHub Actions. The first goes through Okta's client-credentials flow. The second asks the metadata server for an identity token signed by Google. The third uses the OIDC token that Actions provides. Each JWT is then traded for a short-lived Anthropic token through Workload Identity Federation.